**`client.beta.agents` is not part of Messages API skills**

`client.beta.agents`, along with `sessions` and `environments`, belongs to Managed Agents, a different surface of Claude Platform. Agent Skills on the Messages API use none of the three. There, a skill (task-specific instructions and files that Claude loads when relevant) is enabled with two arguments on `client.messages.create(...)`: the `container` parameter, which lists the skills, and the code execution tool, which runs them.

```python
container={"skills": [{"type": "anthropic", "skill_id": "xlsx", "version": "latest"}]},
tools=[{"type": "code_execution_20260521", "name": "code_execution"}],
```